**With Claude's TypeScript SDK and a Zod schema, I assume I still dig the text out, parse the JSON and run it through Zod myself. Right?**

No, the SDK covers those steps when you use structured outputs, the feature that has Claude answer in JSON matching your schema. Two helpers split the work. `zodOutputFormat()` transforms the Zod schema for the request. `client.messages.parse()` then validates the response and places the parsed result in `response.parsed_output`, with a type that matches the schema.

```typescript
import { z } from "zod";
import { zodOutputFormat } from "@anthropic-ai/sdk/helpers/zod";

const Lead = z.object({ name: z.string(), demo_requested: z.boolean() });
const client = new Anthropic();

const response = await client.messages.parse({
  model: "claude-opus-5-6",
  max_tokens: 1024,
  messages: [{ role: "user", content: "Extract: John Smith wants a demo." }],
  output_config: { format: zodOutputFormat(Lead) }
});

console.log(response.parsed_output); // already parsed and validated
```